A `system.message` event adds to a Claude Managed Agents session's instructions without overwriting them. The agent definition's `system` field holds the top-level system prompt, which stays fixed for as long as the session lasts. Sending `system.message` leaves that prompt in place and appends privileged system-level context as a `role: "system"` turn. The event is model-gated, so the agent's primary model must support it; Claude Sonnet 5, for example, does not.